**Why an allowed folder turned read-only in Claude Desktop**

If `~/Work` unexpectedly becomes read-only in Claude Desktop, look for a read-only `allowedWorkspaceFolders` entry such as `~/Work/%X%/a` whose variable is unset or unsupported. Version 3.6556.1 (2026-10-22) made the folder that holds such a `%VAR%` read-only, and on SSH hosts any `%VAR%` triggers this. The effect widens to all allowed folders when the entry begins with the variable. An exception covers variables that belong to another system: `%APPDATA%` on macOS or SSH continues to be ignored.